Deprecated and removed lead to different results for a Claude API request that sets a fixed thinking budget. Removal is the case on Fable / Mythos 5/5.1/5.2, on Opus 4.7 and later, and on Sonnet 5 and later, where including the budget makes the request fail with a 400. Opus 4.6 and Sonnet 4.6 are the two models on which it is marked deprecated instead. Code being moved to adaptive thinking can be searched for the parameter's name, `budget_tokens`.